Zero data retention did not cover Claude Fable 5.2 or Claude Mythos 5.2 by default when Anthropic launched them on November 9, 2026. Both models required 30-day data retention. The one exception was express authorization from Anthropic, without which neither `claude-fable-5-2` nor `claude-mythos-5-2` was available under zero data retention.